Out of old habit, Viktor plans to adjust the randomness setting on his API calls to improve the lease summaries his app produces. The Claude Cookbook guide "Summarization with Claude" (August 7, 2024) steers him to a different control. Sampling parameters such as `temperature` are not supported on current Claude models, and the request parameter it recommends tuning for summarization is `max_tokens`. In the guide's Python code, the call to `claude-sonnet-5-5` that summarizes a sublease agreement sets it to 8192, where `client` is the Claude API client and `prompt` holds the instructions and document text:

```python
response = client.messages.create(
    model="claude-sonnet-5-5",
    max_tokens=8192,
    messages=[{"role": "user", "content": prompt}],
    stop_sequences=["</summary>"],
)
```

Viktor can vary `max_tokens`, leave `temperature` out of the request, and compare the summaries in his evaluation.